Two colleagues at a parts distributor maintain MCP servers, one in TypeScript and one in Python. Both want to give Claude a standing hint about tool order, and both ask where it goes in the code and whether some clients will ignore it.

The hint is the server's `instructions` string, which lands in Claude's system prompt. As shown in the `build-mcp-server` skill of the `mcp-server-dev` plugin (anthropics/claude-plugins-official), TypeScript takes it in the second argument of the `McpServer` constructor:

```typescript
const server = new McpServer(
  { name: "my-server", version: "1.0.0" },
  { instructions: "Always call search_items before get_item — IDs aren't guessable." },
);
```

Python passes it as a keyword argument to `FastMCP`:

```python
mcp = FastMCP("my-server", instructions="Always call search_items before get_item — IDs aren't guessable.")
```

Neither colleague needs a capability check or a fallback. The skill's capability table lists `instructions` as declared implicitly, needing no client support, and always working.